Scheduled tasks in Claude each have their own approval mode. For a task that uses the Google Calendar connector, select **Manual** if you want to approve its calendar changes. When Claude asks for approval, selecting **Allow for all scheduled runs** lets later runs use that tool without asking. To undo that choice, open the scheduled task, set it to **Manual**, and remove any approval listed under **Always allowed**.